Session volumes on Docker Compose, the per-session `/workspace` storage of self-hosted Claude Managed Agents, have no size limit and sit on the same disk as the database. They can fill that disk and stop the database. Monitor it, free space when it runs low, and list the size of every volume with:

```bash
docker system df -v
```

Never use `docker volume prune --all` on the Docker host. That command deletes the files of live sessions that are between turns.